**The Ashby plugin for Claude: lookup tools compared with action tools**

Ashby's page in the Claude marketplace names 16 tools for working with recruiting data. Sorted by name, twelve of them describe, search for, filter or get information, and four add, change, consider or create something.

| Group | Count | Tools |
|---|---|---|
| Record lookup | 4 | `describe_object_fields`, `filter_records`, `search_records_by_name`, `get_record_details` |
| Candidate, interview and pipeline retrieval | 7 | `get_candidate`, `get_interview_plan`, `get_interview_details`, `get_job_pipeline`, `get_pending_tasks`, `get_submitted_feedback`, `get_upcoming_interviews` |
| Documentation search | 1 | `search_product_docs` |
| Action | 4 | `add_note_to_candidate`, `change_application_stage`, `consider_candidate_for_job`, `create_candidate` |

The first two groups differ in how specific their names are. Record lookup tools refer to records and objects in general, with no mention of a particular kind. Each of the seven retrieval tools names its subject, and three of them mention interviews: the plan, the details and the upcoming ones. The remaining four name a candidate, a job pipeline, pending tasks and submitted feedback.

One tool, `search_product_docs`, stands apart because its name points at product documentation and not at hiring records.

Among the action tools, three have "candidate" in the name, while `change_application_stage` refers to an application. The prefix `get_` appears on eight of the 16 tools, counting `get_record_details` along with the seven retrieval tools, and on none of the action tools.